**Q: Added a federated connection in Claude Tag, went back to my open thread, Claude doesn't use it. Why?**

A Claude Tag thread that is already running isn't told about a connection added after the thread started. This holds for connections made through **Federated agent access**: gateways, AWS roles, Google Cloud identities, and authorization servers. Test a new connection in a new thread. If you want to stay in the existing thread, you have two options. You can ask Claude for the service by name, or you can send this command in that thread:

```
@Claude !restart
```

Also confirm that the connection applies to the channel you're testing in.